**Q: I built a fixed pipeline of Claude API calls that turns meeting notes into action items. Can users throw other kinds of requests at it too?**

It isn't designed for that. What you built is a workflow, a predefined series of calls to Claude, and workflows are dedicated to solving specific types of tasks. That makes them far less flexible than agents, in which Claude gets basic tools and plans how to use them.

The user experience is generally more constrained as well, because you need to know the exact inputs to the flow. Yours expects meeting notes. If you truly need to handle unpredictable, varied requests, consider an agent, keeping in mind that agents are less predictable and complete tasks successfully at a lower rate.